An office manager at a small architecture firm keeps a spreadsheet of the software the staff use, with a column for who stands behind each item. A colleague has added a Claude extension that edits slide decks, and because a Microsoft product appears in its name, the manager is about to record it as Microsoft-approved.

That entry would be wrong. The marketplace listing for PowerPoint (By Anthropic) states: "It is not affiliated with or endorsed by Microsoft Corporation." The extension operates Microsoft PowerPoint on macOS, using AppleScript automation to control the application, but controlling the program does not make the extension a Microsoft offering. The name itself attributes it to Anthropic. In the spreadsheet, the manager can describe it as an extension by Anthropic that lets Claude create presentations, manage slides and edit content, with no Microsoft affiliation or endorsement.